People cannot start using a new Claude for Government organization until it has seats, and how it gets them depends on the billing account that funds it. If the account has no pool of seats, the answer is a seat tier belonging to the organization itself. Otherwise, the tenant administrator assigns seats to the organization on the Seats page.